Accelerize360 Inc is a Salesforce and Snowflake consultancy listed as a Select-tier service partner on the Claude Marketplace. Its listing says it helps businesses harness trusted data and strengthen their customer relationships. The range of its work goes from data innovation and customer segmentation to AI agents that are built on reliable data.